**I want my formatter to run whenever Claude Code edits a file. Which feature?**

Use a hook. Hooks run something you define, such as a shell command or an HTTP request, when Claude Code reaches a lifecycle event, and they fire on that event without Claude deciding to trigger them. That makes them the right fit when an action must happen the same way every time and doesn't need Claude to think about it.

Formatting or linting after edits is a typical case. Others include blocking unsafe commands such as `rm -rf /`, logging, and sending notifications, for example posting a Slack message when a session ends.